**Q: Is `group_type` still the right field to read on rate limits in the Anthropic TypeScript SDK? That's what our dashboard has always used.**

It's deprecated. Version 0.127.0 (2026-09-18) added `group`, which includes a `display_name`, to rate limits and deprecated `group_type` in the same change. Move your dashboard over to `group`.

If the dashboard also covers workspace rate limits, a later release is relevant. Version 0.129.0 (2026-09-28) added `include_inherited` and `source` to workspace rate limits. Using `group` takes 0.127.0 or later, and using `include_inherited` or `source` takes 0.129.0 or later.